**Worked example: finding the pump station that exceeded capacity**

Meridian, a fictional engineering consultancy, holds 12 CSV files. Each file belongs to one pump station and records a year of flow readings. Meridian wants to learn whether any station ever went over its design capacity and, if one did, when. A question that needs calculation across this many files fits code execution, the Messages API tool with which Claude writes Python and runs it in a container on Anthropic's side.

**Building the message.** Meridian's program uploads the files with the Files API and collects a file ID for each. It then writes one message containing the question and 12 `container_upload` blocks, one per file, each holding a file ID. The CSV files are loaded onto the container, and Claude's code is able to open them there.

**Sending the request.** The program makes one request. In the usual case the finished answer comes back from that request. The exception is a long-running turn, which the API can pause, returning a `stop_reason` of `pause_turn`.

**Reading the response.** The program finds Claude's answer after the commands that Claude ran.

**The result.** In a demo recorded in September 2026 on Claude Sonnet 5 (`claude-sonnet-5`), Claude answered that Station 7 went over its design capacity of 600 L/s twice, in April and May 2025. Results may differ on newer models.